Running Claude's Small Business plugin well is an act of delegation that has two moves. The first is to put the job into plain words so that Claude picks the right skill, a skill being a set of instructions for one specific task. The second is to stay involved while the work happens and to read what Claude stages before anything goes out. Claude acts as a collaborator under the user's direction: it brings the capability, and the user keeps the intent and the judgment calls.